Marta, an IT coordinator at a university, reads an announcement about Auto mode that talks about "client-side checks" and "server-side checks." She runs Claude Desktop on third-party inference (3P) with Amazon Bedrock and can't tell which part of her setup each phrase points to.

Both terms describe who reviews Claude's actions in Auto mode, the mode in which a safety check blocks actions it judges risky. "Client-side checks" refers to the built-in safety check in Claude Code, which runs Claude Desktop's sessions and reviews actions when the provider doesn't. That built-in check ends on February 16, 2027, at 10 AM Pacific Time (18:00 UTC), for all organizations. "Server-side checks" refers to the review that the model provider performs. For Marta, the client-side checks are the part that is ending.